**Do I have to switch skills on in the Agent SDK? I figured they stay off until I pass the `skills` option.**

They're on without it. If you omit the `skills` option on `query()`, the Claude Agent SDK enables the user and project skills it discovers and makes the Skill tool available, which matches how the Claude Code CLI behaves.

Discovery happens on the filesystem and is governed by `settingSources` (`setting_sources` in Python), the option that selects which settings locations are read. Skills in `.claude/skills/` are found automatically when that list includes `"project"`. This TypeScript call picks them up with no `skills` option at all:

```typescript
import { query } from "@anthropic-ai/claude-agent-sdk";

for await (const message of query({
  prompt: "Review this PR using our code review checklist",
  options: { settingSources: ["project"] }
})) {
  if (message.type === "result" && message.subtype === "success") {
    console.log(message.result);
  }
}
```